Chat bridges built on Claude Managed Agents usually forward follow-up messages without waiting, since user events are queued server-side. That habit breaks while the session is paused at its budget cap (`stop_reason: budget_reached`). A `user.message`, or anything else that begins new work, gets a 400 response listing what is allowed. Only four types pass during the pause: `user.interrupt`, `user.custom_tool_result`, `user.tool_result` and `user.tool_confirmation`. They are known as settle events.